If you want an API to be usable from Claude and also from other AI assistants or code editors, the same server can cover them all, on one condition: each assistant or editor has to support MCP. This reuse is possible because MCP (Model Context Protocol) is an open-source standard, which means an MCP server is not tied to Claude alone.